Say you have a key file named `gcp-key.json` for a self-hosted Claude Managed Agents server on Docker Compose. Copy it next to `docker-compose.yml`, then mount it by adding `- ./gcp-key.json:/etc/cma-server/gcp-key.json:ro` to `x-server-mounts`. The server sees the file at the in-container path that follows the first colon, so give it `/etc/cma-server/gcp-key.json`, either through the setting that names the file or through a variable in `.env`. A value in `.env` isn't passed along unless the variable's name appears under `environment:` for the `cma-server` service. Finish with `docker compose up -d`.